`tools/call` is one of the MCP requests in which the Claude API includes W3C trace context. The API sends a `traceparent` in the request's `params._meta`, and in a `tools/call` request that value references the MCP client span. An MCP server that uses this `traceparent` for its own OpenTelemetry spans places them under the Claude API's spans. The API includes the value when your request has a `traceparent` header or when a telemetry destination receives the request's spans.